**robots.txt and Anthropic's bots**

The robots.txt file is where a website publishes directives for web robots, including "do not crawl" signals. Anthropic's bots respect those signals by honoring industry standard directives in robots.txt. This applies to all three of them: ClaudeBot, which collects potential training content; Claude-User, which accesses sites when people ask Claude questions; and Claude-SearchBot, which analyzes content to improve search responses.